Code that checks a member's progress in a Claude Academy course has to look one level down, because values such as `enrolled`, `in_progress` and `withdrawn` sit in a `type` field inside an object, as in `"status": {"type": "enrolled"}`. Any unfamiliar value should count as not completed. That object is the `status` of each enrollment from the Claude API's beta List Academy Enrollments endpoint, `GET /v1/organizations/academy/enrollments`. Claude Enterprise organizations call it with an Admin API key carrying `read:academy`. Organizations with HIPAA readiness enabled and Claude Platform (Claude Console) organizations do not have it.